Nothing moves on screen for a while when a slide-deck builder has Claude pass a full presentation outline to its layout tool. The outline is a tool argument, so the text-printing loop in the PHP app never displays it. The designer asks for a preview pane that fills as the outline forms.

Streams in the Anthropic PHP SDK deliver tool input in fragments through `InputJSONDelta` deltas. Each fragment is in the `partialJSON` property, with `JSON` written in capitals:

```php
foreach ($stream as $event) {
    if ($event instanceof RawContentBlockDeltaEvent && $event->delta instanceof InputJSONDelta) {
        echo $event->delta->partialJSON;
    }
}
```

These fragments serve the live display. To run the layout tool, the app takes the parsed input from a `MessageAccumulator` message and validates it first, since invalid JSON yields empty input. On `->beta->messages`, the `Beta`-prefixed classes apply.